Migration steps for Claude on Google Cloud are chosen by where you are going. Heading to Claude Models on Google Cloud (Google managed) from the Anthropic managed offering has one set of steps, and heading to Claude Models on Google Cloud (Anthropic managed) from the Google managed offering has another. Code that authenticates with an API key against `api.anthropic.com` starts from neither offering; its calls can be brought to the Anthropic managed one by moving from an existing Anthropic organization.